A logistics software company builds route-planning tools on the Claude Platform, and its operations lead wants usage figures pulled into a weekly report. She finds two analytics interfaces from Anthropic and assumes that one is a newer version of the other.

They are two separate product analytics APIs, and the choice depends on which Claude product the organization manages. The Claude Code Analytics API serves organizations that use the Claude Platform and reports daily Claude Code productivity metrics. The Claude Enterprise Analytics API serves Claude Enterprise organizations and reports engagement, adoption, and cost data across Claude products.

The keys differ too. For the first, an organization admin creates a Console Admin API key in the Claude Console. For the second, the primary owner creates an Analytics API key in claude.ai. Because her company uses the Claude Platform, she asks an organization admin for a Console Admin API key.